At a ski resort operator, the snow-report agent must call a company relay that accepts the `rawPredict` requests of Claude Models on Google Cloud (Google managed). The developer wonders which Google login to hand the self-hosted Claude Managed Agents server.

It gets none. With the `vertex-raw-predict` gateway format, the server sends the gateway's own credential, taken from the same `credentials` block that the other formats use:

```yaml
inference:
  provider: gateway
  gateway:
    url: "https://llm-gateway.example.com/v1/projects/my-project/locations/global/publishers/anthropic/models/{model}:rawPredict"
    format: vertex-raw-predict
    model_map:
      claude-opus-5-6: "claude-opus-5-6"
  credentials:
    supplier: env
    env: { var: LLM_GATEWAY_KEY }
    send_as: { header: x-api-key }
```

The `url` must finish with `/{model}:rawPredict`. A model needs a `model_map` entry even when both IDs are identical, as they are here. Values are quoted and can't include a colon.